Each card in a charity's volunteer-coordination board should show who owns a cloud conversation with Claude. The developer planned for a person and a bot appearing together, and for an email always being present. Neither assumption matches the Compliance API's remote session list (`GET /v1/compliance/apps/sessions/remote`, Claude Enterprise only).

A session belongs to a user or to an agent, never both. When a user owns it, `user` holds `id` and `email_address`, and `agent_id` is `null`. When an agent owns it, as with a Claude Tag session started by a Slack mention, `user` is `null` and `agent_id` holds an ID prefixed `cagt_`.

The card can branch on whether `user` is `null`. It should fall back to `user.id` for display, because `email_address` is `null` once the owner is no longer a member of an organization the key can read.